**Getting a typed result from an MCP tool with no output schema**

To turn untyped tool output into a typed value inside a programmatic tool calling sandbox, a Model Context Protocol (MCP) host can have a small model such as Claude Haiku or Gemini Flash coerce it. This suits single-shot calls outside loops, on tools lacking `outputSchema`. Each call takes longer, and fields can be hallucinated or dropped, so the output needs validation against the expected type before it is used. The host brokers the request along the stub-interception path that MCP tool calls take, leaving the sandbox without any network connection of its own. The helper is `extract(value, ExpectedType)`.